**All Claude Sonnet versions add the same tool prompt, don't they? I was going to hard-code one constant.**

They differ, so store a value per model. With at least one tool provided, the Claude API's automatic tool use system prompt has these token counts (`tool_choice` `auto`/`none`, then `any`/`tool`):

- Sonnet 5.6: 285, with no `any`/`tool` count listed
- Sonnet 5.5: 286, with no `any`/`tool` count listed
- Sonnet 5: 354 and 474
- Sonnet 4.6: 497 and 589
- Sonnet 4.5: 496 and 588
- Sonnet 4: 313 and 315

Sonnet 4.5 is retired except on Amazon Bedrock (bedrock-runtime), and Sonnet 4 is retired except on Claude Models on Google Cloud (Google managed). Your tool definitions are counted on top of these numbers.